Community Moderator is the Model Context Protocol (MCP) project role responsible for Code of Conduct enforcement and incident handling. Its holders get moderation tools on Discord and on GitHub Discussions. The role is a parallel track on the MCP Contributor Ladder, and a person needs Member status, the rank of an established and active contributor, to take it on.